**Worked example: three questions from a new developer**

Priya has joined a small company whose product is built with the Claude API, Anthropic's programming interface for using Claude from code. During her first week she brings three administrative questions to Tomas, the developer who set up the integration.

Her first question is about credentials. She has seen that the project relies on an API key and wants to know where keys are managed. Tomas points her to the Claude Console, which is where developers building with the Claude API look after their keys.

Two days later she is asked how much the product has been using the API. Again Tomas sends her to the Console, because usage is managed there alongside keys.

At the end of the week a colleague asks Priya where billing for the Claude API is handled. This time she answers without help: billing is the third thing that the Claude Console manages.

Priya then writes a short note for the next new hire:

1. We build the product with the Claude API.
2. We manage API keys, usage, and billing in the Claude Console.
3. For background reading, the Claude Help Center has a collection called Claude API and Console, which includes groups of articles on Pricing and Billing, Troubleshooting, and Claude API Usage and Best Practices.